**The managed tier in the Claude Code settings hierarchy**

Server-managed settings (fetched from Anthropic's servers) and endpoint-managed settings (deployed to devices through MDM, registry policies or managed settings files) share the highest tier of the Claude Code settings hierarchy. A key set in that tier takes precedence over the same key in a user's own settings files or in a `--settings` value, apart from the documented exceptions to managed settings precedence. Allow rules work differently: a user's allow rules merge with the managed ones unless the admin locks the list.